**After the research tools finish, my agent should switch to a terse reporting style. How do I give Claude new system-level guidance without restarting the SDK tool runner?**

Add a system message to the conversation. This works on models that support mid-conversation system messages and tool changes. In the tool runner (beta), first take over the message history, meaning your code manages the messages for that turn. Then append the system message after the turn's tool results.

Takeover differs by SDK. In C#, for example, `PushMessages()` makes the runner skip its automatic append, so you push the assistant message and tool result yourself.

Leave the original system prompt alone. It can't be edited on a message thread, which the runner uses by default where threads are available. On models with preserved thinking, editing it invalidates later thinking blocks and can produce a 400 error.